To make sure her grant-screening agent always ends with a decision, Amara forces it to call a tool. She also wants the model to reason before choosing, so she has adaptive thinking turned on. The two settings conflict: in a Claude Messages API call with `thinking={"type": "adaptive"}`, forcing a tool call with `tool_choice` suppresses the thinking pass.

The claims agent in the Claude Cookbook's "Cost Optimization on the Claude API" (August 9, 2026) avoids this on its Sonnet decider. It leaves `tool_choice` unset and asks for the action in the system prompt instead. Amara's version with the Python SDK:

```python
r = client.messages.create(
    model=SONNET,
    max_tokens=2048,
    thinking={"type": "adaptive"},
    system=rules + "\nTake exactly one action via the tools provided.",
    tools=terminal_tools,  # only the decision tools
    messages=messages,
)
```

Here `rules` is her decision criteria. Since the call is now requested rather than forced, she should handle a reply with no `tool_use` block; the Cookbook's agent records `"NONE"` then.